Dmitri runs a small surveying firm and has a Rust tool that must send site reports to Claude Platform, show what is stored there, fetch content back and clear out old items. The rest of his tool already uses the SDK's beta client.

The Anthropic Rust SDK covers each step with `client.beta().files()`:

- `upload(FileUploadParams)`: `POST /v1/files`, returns `BetaFileMetadata`.
- `retrieve_metadata(FileRetrieveMetadataParams)`: `GET /v1/files/{file_id}`, returns `BetaFileMetadata`.
- `list(FileListParams)`: `GET /v1/files`, returns `Page<BetaFileMetadata>`.
- `download(FileDownloadParams)`: `GET /v1/files/{file_id}/content`, returns `ByteStream`.
- `delete(FileDeleteParams)`: `DELETE /v1/files/{file_id}`, returns `BetaDeletedFile`.

```rust
// params: FileUploadParams
client.beta().files().upload(params).await
```

Details about a file and the file's content come from different calls. `retrieve_metadata` gives the former, and `download`, whose path ends in `/content`, gives the bytes.